**`client.beta.environments.create` (Ruby SDK)**

`client.beta.environments.create` creates a Claude Managed Agents environment from a `name` and a `config` hash. This example uses the `"cloud"` type with `"limited"` networking, and sets both `allow_package_managers` and `allow_mcp_servers` to true:

```ruby
environment = client.beta.environments.create(
  name: "my-dev-env",
  config: {
    type: "cloud",
    networking: {type: "limited", allow_package_managers: true, allow_mcp_servers: true}
  }
)
puts "Environment ID: #{environment.id}" # env_...
```

The returned object's `id` has the form `env_...`. A session refers to the environment by passing that ID as `environment_id`.